**Are 1568 and 1568 the right image limits for every Claude model?**

*I hardcoded those two numbers when pre-resizing images for the Claude API in Python, assuming that they were universal.*

They apply only to models on the standard resolution tier. Find out which tier your model is on before resizing, then pass the matching limits. Anthropic's Python reference helper, which computes the size Claude resizes an image to, has this signature:

```python
def resized_size(
    width: int,
    height: int,
    max_edge: int = 1568,
    max_tokens: int = 1568,
) -> tuple[int, int]:
```

`max_edge` is the longest side allowed in pixels, and `max_tokens` is the visual token budget. The defaults describe the standard tier. For a high-resolution-tier model, call it with `max_edge=2576` and `max_tokens=4784`.